In the Claude Security plugin for Claude Code, the configuration interaction audit uses its enforcement-point inventory as the definition of a "security-relevant feature". The inventory lists the program's security mechanisms, such as authentication, authorization and audit logging, together with the code locations where each check actually executes. A feature falls within the audit's scope because its enforcement point is on that list. An option whose name merely sounds like security does not bring a feature into scope.